A legal-research startup lets its working model consult a second model on hard questions. After the team swapped the working model from Claude Opus 5.5 to Claude Fable 5.2, every request came back with a 400 error, though the consulted model was still Claude Fable 5.1.

This setup is the advisor tool, which is in beta: the executor model does the work and an advisor model gives it guidance. A Claude Opus 5.5 executor can pair with several advisors, including Claude Opus 5.5 itself and Claude Fable 5.1. A Claude Fable 5.2 executor is stricter. Its advisor must be Claude Fable 5.2 or Claude Mythos 5.2, and any other choice produces a 400 error.

The fix is to update two model names together. When the executor becomes `claude-fable-5-2`, set the advisor's `model` to `claude-fable-5-2` or `claude-mythos-5-2`. Claude Mythos 5.2 is available only to organizations verified through Anthropic's verification programs.